**Fields removed from beta user profiles in 1.18.0**

`trust_grants` (along with its type), `external_id` and `external_user_onboarded_at` were removed from beta user profiles in version 1.18.0 of the Anthropic TypeScript SDK, dated 2026-12-07. Their replacements are, in the same order:

- `programs`
- `external_user_details.reference_id`
- `external_user_details.onboarded_at`

The older format is still returned when a request passes the beta value `user-profiles-2026-08-18` or `user-profiles-2026-09-04`, but the 1.18.0 types do not describe that format.